Before handing a skill to her team, a property manager wants a quick picture of a test run: what it produced, how much, and whether anything went wrong.

In the skill-creator plugin (anthropics/claude-plugins-official), the executor agent's output file `metrics.json` records this alongside its tool call counts. `total_steps` is the number of major execution steps. `files_created` lists the output files created, and `errors_encountered` is the number of errors during execution. Two fields measure size in characters: `output_chars` is the total character count of output files, and `transcript_chars` is the character count of the transcript. The schema's sample values are:

```json
"total_steps": 6,
"files_created": ["filled_form.pdf", "field_values.json"],
"errors_encountered": 0,
"output_chars": 12450,
"transcript_chars": 3200
```

She finds the file at `<run-dir>/outputs/metrics.json` and reads these five fields to answer her questions.